Adding Claude Code managed settings in order to set proxy variables for Claude Desktop local sessions has two consequences to plan for. On Windows, developers lose WSL sessions once a managed settings file is created, and they get them back only when you allow them. On any computer that had no Claude Code managed settings before, the policy Desktop hands to sessions must be kept in force, which you do by giving the value `"merge"` to the `parentSettingsBehavior` key.